A podcast show-notes generator keeps a short hard-coded list of "models that might decline," holding only the Opus model that the team once saw return an empty reply. Every other model skips the check.

The list is too short. On the Claude API, the Messages API has classifier refusals, with status Available, on twelve models:

- Claude Fable 5.2, 5.1 and 5
- Claude Mythos 5.2, 5.1 and 5
- Claude Opus 5.6, 5.5 and 5
- Claude Sonnet 5.6 and 5.5
- Claude Haiku 5.5

A classifier refusal is an HTTP 200 response with no answer or part of one, and `stop_reason` set to `refusal`. The generator should test `stop_reason` for all twelve models before it reads the content. These twelve are the Claude API's list, and other platforms have their own, such as Amazon Bedrock, which lists eight.